"We're okay; we sorted it ourselves" is what a teacher may hear on coming back to students who would once have sat stuck while a classmate got help. Adam Webster described this scene, explaining that the students feel amazing since they controlled the problem-solving, despite having had assistance. The help came from RileyBot, the Claude-based learning assistant for K-12 students that Webster designed, which the teacher tells waiting students to start with.